**Q: Oops, I ran `claude rm` on the wrong Claude Code session. Is the whole conversation deleted?**

No, the conversation is kept. `claude rm` takes the session off the list, and you can find it again with:

```bash
claude --resume
```

Claude Code 2.1.323 (November 12, 2026) changed the wording to make this clear. Both `claude rm` and the agents view were changed to say that a session is removed from the list, not deleted, and the help for `claude rm` was changed to say that the conversation is kept and that `claude --resume` lists it.